**New to Managed Agents. When a user reopens an old conversation in my app, how do I load the earlier messages?**

Call `GET /v1/sessions/{id}/events`. In Claude Managed Agents (beta), that endpoint returns the session's full event history as a paginated list. In the Python SDK:

```python
history = client.beta.sessions.events.list(
    session_id=session_id,
)
```

The SSE stream at `GET /v1/sessions/{id}/events/stream` can't do this job, because it gives only live events from the moment of connection onward. Connecting to it shows nothing from earlier in the conversation.

If the screen needs both the past and new activity, open the stream first, fetch the history second, and dedupe by event ID. The live-preview events `event_start` and `event_delta` are stream-only and won't appear in the list.